Graham's screenwriting assistant condenses long sessions into one loose paragraph. Afterward, the summary no longer records which endings the writer turned down or which scene was in progress.

A structured summary fits his problem, and the Claude Cookbook recipe "Session memory compaction" (Python, Anthropic SDK, `claude-sonnet-4-6`) shows one. Its example session memory, a summary of a detective-story conversation in less than 2K tokens, uses six headings:

- **User Intent**: what the user asked for.
- **Completed Work**: the approved plot, characters, outline and drafted chapters.
- **Errors & Corrections**: the three plot ideas that the user explicitly rejected.
- **Active Work**: Chapter 2 is complete and Chapter 3 comes next.
- **Pending Tasks**: the chapters still to draft.
- **Key References**: critical addresses, the timeline and contract terms.

Using the same headings gives Graham's rejected endings and current scene their own places in the summary.